A mid-conversation system message (`role: "system"` in `messages`) that carries content causes a 400 error from the Claude Messages API when it is misplaced. The allowed spot is immediately after a `user` turn, or an `assistant` turn ending in a server tool result, with either an `assistant` turn or the end of the array next. One rejected position is the gap between an `assistant` `tool_use` block and the `tool_result` answering it.